**We have two Claude Managed Agents setups with different primary models. The same system-context event goes through on one and bounces on the other. Why?**

Check the error. If it is `model_does_not_support_mid_conversation_system`, the second session's primary model does not accept `system.message` events, and the API rejects them for that reason. In Claude Managed Agents (beta), support for this event depends on the primary model, so the same payload can be valid for one session and refused for another.

Where the model does support it, `system.message` appends privileged system-level context. That context applies to the turn it accompanies and to every subsequent turn, so write it as a lasting instruction and not as a one-off note.